A data-migration tool reports "40% copied" and then "80% copied" to Claude back to back. Elsewhere, a retry bug sends a second answer after the job was already reported finished. Both requests fail the same way.

The Claude Messages API returns the 400 error `each tool_use must have a single result` when two results for one call have no response from Claude between them. With async tools, the older result decides the repair.

In the first case the older result is a progress update, a running result sent after the call's first one. The developer replaces both results with one block that holds the output of both and takes the `status` of the newer result. In the second case the older result is final, so the developer drops the newer one: a call accepts no more results after its final result.